# Decision guide: which July 2026 Claude Code version covers your need?

When deciding whether a Claude Code installation has to be updated, compare the output of `claude --version` with the release that introduced the behavior you want.

**You work in VS Code and want Remote Control on for every session.** Version 2.1.203 (July 7, 2026) is the release that added the Settings toggle "Enable Remote Control for all sessions".

**Your MCP server needs to know about extra directories.** Version 2.1.203 also covers this. It put the session's additional working directories into MCP (Model Context Protocol) `roots/list` and sent `notifications/roots/list_changed` on any change to that set.

**You want path suggestions while switching directories.** Look to 2.1.206 (July 9, 2026), which gave `/cd` directory path suggestions like those of `/add-dir`.

**You sign in through an Anthropic-operated public gateway endpoint.** Support for these endpoints reached `/login` in 2.1.206.

**You want auto mode on Bedrock, Vertex AI or Foundry without an opt-in.** Version 2.1.207 (July 11, 2026) made this permission mode available on those platforms with no `CLAUDE_CODE_ENABLE_AUTO_MODE` opt-in. If your preference is the reverse and you want auto mode off, use `disableAutoMode` in settings.

**You rely on the default model on Bedrock, Vertex or Claude Platform on AWS.** Moving to 2.1.207 mattered here even for people who had not asked for anything new, because that release switched the default on those three platforms to Claude Opus 4.8. Foundry was not named in the default model change.